**Worked example: what the Claude API processes after a follow-up on Claude Haiku 4.5**

Claude Haiku 4.5 by default keeps thinking blocks (Claude's reasoning output) only for the turn in progress. Consider a weather assistant on this model, with prompt caching in use. The user asked about Paris, Claude thought and called a tool, the application returned the result, and Claude thought again and answered. The user has now typed something new, and the application sends the whole history:

```text
User:      What's the weather in Paris?
Assistant: [thinking 1] [tool_use]
User:      [tool_result, cache breakpoint]
Assistant: [thinking 2] [text]
User:      [text, cache breakpoint]
```

The last message is plain text rather than a tool result, which causes stripping. The API works from this version instead:

```text
User:      What's the weather in Paris?
Assistant: [tool_use]
User:      [tool_result, cache breakpoint]
Assistant: [text]
User:      [text, cache breakpoint]
```

Comparing the two listings line by line shows a narrow change. Lines two and four each lost a thinking block, and nothing else moved. The assistant's `tool_use` and its text answer survive, as do the `tool_result`, the user's text and both cache breakpoints. Although the application did transmit `[thinking 1]` and `[thinking 2]`, the request is treated as if neither existed.

To find where caching breaks, look for the earliest difference. That is `[thinking 1]` on line two, which sat in front of the `tool_use`. The breakpoint on the `tool_result` is on line three, after that point, so the content leading up to it has changed. The breakpoint is still present, yet it can't preserve the hit: the miss begins at the removed block, ahead of it.